**Skipping permission prompts for specific tools in Claude Code**

To let Claude run `npm test` and read files without asking each time, pass the permission rules `"Bash(npm test)" "Read"` to Claude Code's `--allowedTools` flag (`--allowed-tools` is an equivalent spelling). The approval has exceptions, and reads from network paths are one of them. If the list includes a task-tracking tool, Claude Code additionally opts the session in. A different goal, narrowing the set of tools that are available at all, calls for `--tools` instead, because `--allowedTools` is about prompts.